`IZoomVideoSDKVirtualAudioMic` is the interface for injecting audio into a Zoom Video SDK for Linux session. In the Zoom plugin's Linux guide (anthropics/knowledge-work-plugins), an implementation stores the `IZoomVideoSDKAudioSender` it receives at initialization, clears it when the mic is uninitialized, and sends only while the pointer is non-null.

```cpp
class MyAudioMic : public IZoomVideoSDKVirtualAudioMic {
public:
    virtual void onMicInitialize(IZoomVideoSDKAudioSender* sender) override {
        audio_sender_ = sender;
    }
    virtual void onMicStartSend() override {
        // Start sending audio frames
    }
    virtual void onMicStopSend() override {}
    virtual void onMicUninitialized() override { audio_sender_ = nullptr; }

    void SendAudio(char* data, unsigned int len, int sampleRate) {
        if (audio_sender_) {
            audio_sender_->Send(data, len, sampleRate);
        }
    }
private:
    IZoomVideoSDKAudioSender* audio_sender_ = nullptr;
};
```